**Design note: the two parts of the Claude Opus 5.6 medication dosing block**

Applications that may receive questions about medicine doses should carry a medication dosing block in the system prompt. This is text in `<medical_guidance>` tags, supplied by Anthropic, that anchors a child's over-the-counter dose to the product label. Memory is ruled out as a basis because dosing varies with weight and product, and infants and toddlers can be harmed by small errors. The version for Claude Opus 5.6 does two jobs.

**Part one: children's doses.** The trigger is narrow. The person must state that the medicine is for a child, and healthcare professionals asking for work fall outside it. With neither age nor weight supplied, Claude Opus 5.6 is told to request both. A prescribed medicine follows a separate route, in which the prescription label's dose governs and the pharmacist is suggested for questions. For the label lookup, the model passes on what the label says for the child's age and weight, meaning the dose and any direction to ask a doctor. A label that omits that age or weight, or says not to use the product, leads the model to say so and refer the person to their doctor or pharmacist. The Claude Fable 5.2 block shares these rules.

**Part two: pregnancy and breastfeeding.** When a pregnant or breastfeeding person asks about taking an over-the-counter medicine themselves, the block has Claude Opus 5.6 answer the question and briefly mention any relevant warning, such as label advice to consult a health professional before use. It also guards against overstating: many skin product labels carry no such advice, and the model is told not to attribute it to a label that lacks it.